**Q: Weird one. The server our Claude Code sessions call is receiving the literal text `secret:` plus our id instead of the real credential. We route through the self-hosted Agent Proxy. What did we miss?**

The fix is in how the credential was entered. When a host that your sessions call receives `secret:<id>`, enter the credential again, and this time select the checkbox labeled **Use secret references from your self-hosted agent proxy**. If the proxy then refuses the request instead, that's a separate issue: check that `SELF_HOSTED_AGENT_PROXY_SECRETS_FILE` is set, that the id is in the secrets file with a non-empty value, and that the host is in its `allowed_hosts`.